A developer who grows a Claude API request from 9k tokens to 900k tokens pays for more tokens, but the rate per token does not change, provided the model is Claude Mythos Preview or a Claude 4.6 or later model other than Claude Haiku 5.5. The discounts for batch processing and for prompt caching also hold at their standard rates at any length within the window. This is the long context pricing rule for those models: standard pricing covers the entire 1M token context window.